# What deleting a Claude Console account involves

In Claude Console, deleting an account means deleting the Console organization. The action is taken in Console settings, and its effect reaches every member of that organization. It isn't limited to the person who clicks the button.

Console Admins are the only users who can request deletion. A member who holds any other Console role and wants the organization removed needs a Console Admin to make the request.

Three pieces of preparation come before the deletion itself.

**Identify the organization.** The Admin first confirms which specific Console organization needs to be deleted.

**Tell the users.** All users within the organization are affected, so the Admin makes sure that they are notified before the deletion takes place.

**Back up the data.** Any data that is still needed should be backed up in advance, because the deletion cannot be reversed after seven days have passed.

Consider a team of six people who share one Claude Console organization for a project that has ended. When their Admin deletes it, all six members are affected. The Admin therefore checks that the project's organization is the one being deleted, lets the other five people know ahead of time, and backs up whatever the team still needs. Once seven days have gone by after the deletion, the team can no longer undo it.